**Worked example: one approval, traced through a Claude Managed Agents session**

Consider a multiagent session in Claude Managed Agents in which the primary thread's agent has delegated a review to a subagent named `code-reviewer`. Each agent works in its own session thread. Session threads are always on in Managed Agents, are in beta on every model, and require the beta header `managed-agents-2026-04-01`. The client reads only the primary thread, which is the session-level event stream at `/v1/sessions/{session_id}/events/stream`.

*Step 1: the subagent stops.* The reviewer reaches a tool call that it can't run without permission. The client isn't watching the reviewer's thread, but it still learns of the request, because events that need the client are cross-posted to the primary thread:

```json
{
  "type": "session.thread_status_idle",
  "id": "sevt_01ABC...",
  "session_thread_id": "sthr_01DEF...",
  "agent_name": "code-reviewer",
  "stop_reason": {
    "type": "requires_action",
    "event_ids": ["sevt_01XYZ..."]
  }
}
```

`session_thread_id` identifies the thread that the request came from, `agent_name` names its agent, and `event_ids` lists what is pending.

*Step 2: the client replies.* A permission request is answered with `user.tool_confirmation`, which carries `tool_use_id`. If the reviewer had been waiting for a custom tool's result, the reply would be `user.custom_tool_result` with `custom_tool_use_id`. In both cases the server delivers the reply to the correct thread automatically.

*Step 3: the reply shows up twice.* Someone who later lists the reviewer's thread events may find the confirmation there as well as on the primary thread, and the two records can have different `id` values. They are copies of one response. Pair them by `type` together with `tool_use_id` (or `custom_tool_use_id`), because `id` doesn't link them.